**Which files does the research agent's Dockerfile copy, and in what order? I'm adapting the "Hosting your agent" recipe from the Claude Cookbook.**

After the system packages are installed, the Dockerfile for this Python Claude Agent SDK agent sets the working directory, installs the dependencies and then copies in the code:

```dockerfile
WORKDIR /app
COPY hosting/requirements.txt ./hosting/requirements.txt
RUN pip install --no-cache-dir -r hosting/requirements.txt
COPY research_agent/ ./research_agent/
COPY utils/ ./utils/
COPY hosting/server.py hosting/run_once.py hosting/entrypoint.sh ./hosting/
RUN chmod +x hosting/entrypoint.sh && touch hosting/__init__.py
```

The final step makes `entrypoint.sh` executable. Because `research_agent/` and `utils/` sit outside `hosting/`, the build context has to be the `claude_agent_sdk/` directory. Build from there with `docker build -f hosting/Dockerfile -t research-agent .`.